Sales at a contract-review vendor wants to know whether a prospect qualifies to keep retained Claude conversations in storage it controls. The vendor serves Claude through Amazon Bedrock, and its developer has an old list ID in a notes file but can't tell whether it is current.

Anthropic publishes eligibility lists for Enterprise Frontier Safeguards (EFS), and the check on Amazon Bedrock is the same as on Claude Platform. It begins with the ID of the newest list, which starts with `elst_`. In the Anthropic Python SDK the call sits in the beta namespace:

```python
client = anthropic.Anthropic()

page = client.beta.user_profiles.eligibility_lists.list(
    policy="efs_edc_20261119",
    limit=1,
)

for version in page.data:
    print(version.id, version.file.size_bytes, version.file.sha256)
```

Every entry in `page.data` carries `id`, `file.size_bytes` and `file.sha256`. The developer then downloads that list to search for the prospect, and uses the ID later when creating the customer's user profile.